A data analyst at a nonprofit has her Slack app ready and now needs a way for her server to learn when the agent has finished working. The Slack bridge for Claude Managed Agents in Anthropic's claude-quickstarts repository gets that signal from an Anthropic webhook.

In Claude Console she opens Manage → Webhooks and registers `<url>/managed-agents/webhook`, where `<url>` is her public tunnel address. She subscribes it to two events, `session.status_idled` and `session.status_terminated`, and copies the `whsec_…` key into `ANTHROPIC_WEBHOOK_SIGNING_KEY`.

The endpoint must be in the same workspace as her Anthropic credentials. An endpoint receives events only for sessions in its own workspace, so a mismatch produces zero deliveries with no error. She should match the Webhooks page's workspace picker to her API key's Workspace column, or to the workspace that `ant auth login` signed her into.